**"What's my role?" has more than one answer**

A developer at a coffee-subscription company builds a small directory page showing each engineer's Claude access. Her data model has a single `role` field per person. It breaks on an engineer who works in both the "storefront" and "roastery" workspaces of the company's Claude Console organization.

In a Claude Console organization, roles exist at two levels. Each member has one organization role, such as admin or developer. Each member also has a role in every workspace they can use. A workspace is a section of the organization, often one per team or environment.

The engineer with two workspaces therefore has three entries: one organization role and two workspace roles. The directory needs a single value for the organization role, plus a list that pairs each usable workspace with the member's role in it.